**Which endpoint gives a service account access to a workspace?**

In the Claude API, that is Add Workspace To Service Account: `POST /v1/organizations/service_accounts/{service_account_id}/workspaces`. Put the service account's ID in the path, then send a JSON body with `workspace_id` (the workspace to join) and `workspace_role` (the role the account should have there). The call adds the service account to that workspace with the role you chose and returns a `ServiceAccountWorkspaceMember` object describing the membership. Authenticate with an OAuth access token that has the `org:admin` scope, since this endpoint does not accept Admin API keys.